Accounts in an SSO-configured Claude organization can appear on their own at a person's first login, as long as that person is assigned to the Anthropic app in the Identity Provider. The seat granted is the highest type available when the plan has several, or the Enterprise seat on a single-seat Enterprise plan. Changing it later is a manual step for Admins and above under Organization settings > Members. This login-triggered method is just-in-time (JIT) provisioning.